An Anthropic configuration profile is a named file of settings read by the Anthropic SDK and the `ant` CLI, and it can hold Workload Identity Federation parameters. Once a profile is loaded, the fields it sets explicitly are final, and environment variables cannot override them. The environment only supplies fields that the profile leaves out. `ANTHROPIC_WORKSPACE_ID` shows the rule: it fills `workspace_id` when the active profile has no value for that field, and it does not replace a value already there.